# Troubleshooting entry: MCP server startup in Claude Code 0.2.31 to 0.2.41

**Applies to:** Claude Code releases dated April 2, 2025, used with MCP servers (programs that implement the open MCP standard and that Claude Code connects to).

**First step:** find the installed version, because each remedy below arrived in a particular release.

```
claude --version
```

### Symptom: Claude Code waited on an MCP server before it started

Version 0.2.41 changed this behavior. From that release, MCP server startup no longer blocked the app from starting up. A user on an earlier 0.2 build who saw the app held up by a server was missing that change, and moving to 0.2.41 brought it in.

### Symptom: a server needed a different amount of time to start

The startup timeout is the limit on how long an MCP server gets to come up. Version 0.2.41 made it configurable through an environment variable named `MCP_TIMEOUT`. The variable governed server startup, and it arrived in the same release as the non-blocking change.

### Symptom: a server failed and the error said too little

Version 0.2.31 added an MCP debug mode for this case. Running Claude Code with the `--mcp-debug` flag produced more information about MCP server errors:

```
claude --mcp-debug
```

### Matching the remedy to the version

| Need | Control | Introduced in |
|---|---|---|
| More detail on server errors | `--mcp-debug` flag | 0.2.31 |
| A different startup timeout | `MCP_TIMEOUT` environment variable | 0.2.41 |
| App start that doesn't wait on servers | Behavior change in the release | 0.2.41 |

A build numbered 0.2.37, for example, had the debug flag but had neither of the two startup changes.